A freelance consultant, Lena, is wiring up an assistant for a small travel agency. It will query bookings, summarize the shared inbox and call a partner's API. The setup screens invite her to grant full permissions everywhere, and she wants concrete examples of where to stop.

Anthropic's guide "Zero Trust for AI Agents" supplies three under the heading of least agency, OWASP's term for restricting what each agent tool can do, how often, and where. A database tool gets read-only queries. An email summarizer gets no send or delete rights. An API gets minimal CRUD (create, read, update, delete) operations. Applied to Lena's project, the booking tool can look up records without changing them, the inbox summarizer cannot send or remove messages, and the partner API is limited to a minimal set of those operations.